Time to first output (TTFT), also called time to first visible output, is a latency metric for Claude applications. It measures how long it takes until the first text or tool call appears, after any thinking. TTFT is the best choice when someone watches the response stream. In an app that doesn't stream, first-output timing means little until the app does. The `/claude-api latency-optimize` workflow offers it alongside time to last token (TTLT), which covers the full task.